**`organization.retrieve()` in the Claude Admin API (Python SDK)**

`retrieve()`, called on `client.beta.organization`, takes no arguments and returns information about the caller's own Anthropic organization. It belongs to the Admin API, which manages the organization rather than sending messages and ships in SDK releases from August 26, 2026 on. Here `client` is the default SDK client, which picks up its credential from the environment.

```python
org = client.beta.organization.retrieve()
```

The other SDK languages give every common Admin API operation the same shape and change only the spelling. Go, for instance, spells this call `Organization.Get(ctx)`.